**The phrase "which topics depend on which" in Claude prompts**

"Which topics depend on which" is the wording that leads Claude to answer with a graph when a user is working on a sequence such as a syllabus. The phrase asks about structure, meaning the relationships among items. A graph suits that request because it makes clear where the sequence has flexibility. Prompt wording shapes what Claude returns, so this phrasing is worth using deliberately.